Ravi teaches a structural biology practical and wants students to see two proteins that truly bind the same surface, one natural and one engineered to grip much harder, pass through a computational test.

The sample of the binder-gauntlet skill in anthropics/life-sciences supplies such a pair. Its target is the IgV domain of human PD-L1, an immune-checkpoint ligand, and its public reference panel has two positive controls based on the receptor PD-1. The first is the natural partner, the human PD-1 ectodomain, cut from the PD-1 chain of PDB entry 4ZQK, an X-ray structure at 2.45 Å. The second is an engineered, far tighter high-affinity PD-1 variant, cut from the PD-1-variant chain of PDB 5IUS at 2.9 Å. The 5IUS complex shows the same face of PD-L1 bound more tightly. The sample's `fetch-sample.sh` script saves both entries as `target/4ZQK.cif` and `target/5IUS.cif`.